**Q: I'm writing my first custom classifier for Claude Approvals. What kinds of answers can it give, and can a rule compare them with something like `<=`?**

That depends on each output's `type`. In Claude Approvals (public beta for Team and Enterprise plans), a classifier answers a question about a pull request, and `outputs` in its `def.yml` defines the possible answers. Every output needs one of three types. A `criteria` output needs `values`, a list of words, and a condition can use only `=` and `!=` on it. An `ordinal` output needs `values` listed least first and supports all six operators. A `numeric` output needs whole-number `min` and `max` and also supports all six.

```yaml
outputs:
  risk: { type: ordinal, values: [low, medium, high] }
```

Because `risk` is ordinal, a classifier in the folder `change_risk` can be read as `"repo/change_risk <= medium"`.